**Walkthrough: How Sourcegraph Produced a Feedback Report with Claude**

Sourcegraph, a code intelligence company, built Claude into a weekly community feedback report. In that workflow Claude processed data from various sources and generated comprehensive reports for the product team. Justin Dorfman, Sourcegraph's Open Source Community Manager, described the steps in Anthropic's Claude Enterprise case study.

1. **Choose a Project.** The team began by picking a Project in Claude.
2. **Upload a PDF.** The material went to Claude as a PDF file.
3. **Receive a structured report.** Dorfman said Claude returned it in seconds.
4. **Refine the draft.** By his estimate, "Claude gets it 95% of the way there," and the team added the final refinements.
5. **Send it on.** The finished report went to the product managers.

People stayed in the process at step 4, so the report passed through the team's hands before product managers received it.

Dorfman explained what this condensing gave the company. Claude let Sourcegraph reduce its data while making sure nothing was missed. Teams got a high-level view and could still link directly to the specific sources of feedback. He said the result made their work more strategic.

On the choice of tool, the case study says Sourcegraph picked Claude for this work because of four qualities: superior output quality, comprehension, consistency and reliability. Dorfman's own summary was that Claude "just feels and listens better."